**Two approvers for big pull requests, one for the rest**

Requiring two people above 50 changed files and one person otherwise takes two rules in the Claude Approvals policy file, `.claude/approvals.yml`, both with `paths: ["src/**"]`. The conditional rule has `if: "pr/files_changed > 50"` and `verdict: { claude: comments, seats: 2 }`. The unconditional rule has only `verdict: { claude: comments, seats: 1 }`. That second rule matters because the first stops applying whenever its condition is false. The same pattern holds for any rule with an `if` key: add another for those files that has a `verdict` and omits `if`.